Customers of a tile shop ask its Ruby chat assistant how much floor area they must cover. The developer wants the app's own code to do the math, without writing the back-and-forth between Claude and that code.

The tool runner in the Anthropic Ruby SDK handles this tool execution loop automatically. A tool is a class inheriting from `Anthropic::BaseTool`: `input_schema` links its input class, and `call(expr)` does the work using typed fields such as `expr.operator`. An instance goes in `tools:` on `anthropic.beta.messages.tool_runner`, which lives under the `beta` namespace. `.each_message` iterates over the runner's messages.

```ruby
anthropic = Anthropic::Client.new

class CalculatorInput < Anthropic::BaseModel
  required :lhs, Float
  required :rhs, Float
  required :operator, Anthropic::InputSchema::EnumOf[:+, :*]
end

class Calculator < Anthropic::BaseTool
  input_schema CalculatorInput

  def call(expr)
    case expr.operator
    when :+ then expr.lhs + expr.rhs
    when :* then expr.lhs * expr.rhs
    else raise ArgumentError, "Unsupported operator: #{expr.operator}"
    end
  end
end

anthropic.beta.messages.tool_runner(
  model: Anthropic::Model::CLAUDE_OPUS_5_6,
  max_tokens: 1024,
  messages: [{role: "user", content: "What's the area of a 4.2 by 3.5 meter room?"}],
  tools: [Calculator.new]
).each_message { |message| puts message.content }
```